**A supplier just sent us a restated bid. How does the claude-for-manufacturing bid record tell the new one from the old one?**

The required `bid_ref` field on the supplier bid record has this form:

```
<event_ref>/<supplier_id>/<n>
```

Here `event_ref` identifies the sourcing event, for example `SRC-2026-10-14-PN-4471-B-BO`, and `n` increments when a supplier restates. The restatement therefore carries a different `bid_ref` from the original. The optional `supersedes` field, a string or null, holds the `bid_ref` that the restatement replaces. The middle part, `supplier_id`, is the vendor record ID, or it is `unlisted` with the name recorded as the supplier wrote it. These rules come from the plugin's supplier-bid contract.